**Code review: a Ruby chat service with refusal fallback and shared history**

*Context.* The service calls the Claude API through `Anthropic::BetaRefusalFallbackMiddleware`, the Ruby SDK's beta middleware that retries `stop_reason: "refusal"` responses on listed fallback models. It streams, uses tools, and saves transcripts that a second worker replays. The author described three choices.

**"I delete `fallback` blocks before saving."** The main client doesn't need this. A `fallback` block marks a handover between models, and the middleware takes these blocks out of outgoing history, so stored responses can stay intact. The replay worker is another matter, because it has no middleware. If it gets the blocks, it sends them verbatim, and the API requires a `server-side-fallback` beta for that.

**"The middleware cleans up the interrupted turn."** Not in Ruby, and not in Python or TypeScript either. After a mid-stream fallback, this service has to omit what precedes the last `fallback` block among thinking blocks, `connector_text`, `tool_use`, and `server_tool_use` blocks lacking a result. Please add that filter.

**"I also strip thinking from all earlier turns."** The middleware doesn't do that itself. In turns with no `fallback` block, thinking goes through as is, and the API drops what the fallback model is unable to read.

**One omission.** No state is passed. Without it, each request begins again at the model you requested, and Ruby logs one warning, as every SDK other than Go does. Create one state per conversation and pass it on each call:

```ruby
state = Anthropic::BetaFallbackState.new
# on each beta Create a Message call:
#   request_options: {fallback_state: state}
```